**How do I group a session event with the step of my Ruby app that caused it?**

Give that step an OpenTelemetry span, meaning a named unit of work in a trace, and send the event to the Claude API before the span's block ends. Two calls make up the pattern. The outer one belongs to the application's tracer and opens the block. The inner one comes from the Anthropic Ruby SDK and delivers the session event.

```ruby
tracer.in_span("summarize_issues") do
  # client.beta.sessions.events.send_ is called on this line
end
```

So the wrapper is `tracer.in_span`, and the method to call inside it is `client.beta.sessions.events.send_`, which lives under `beta`.